**The practice profile read by `aia-generation`**

The `aia-generation` skill in Anthropic's ai-governance-legal plugin reads the team's practice profile from this path:

```
~/.claude/plugins/config/claude-for-legal/ai-governance-legal/CLAUDE.md
```

Under the heading `## Impact assessment house style`, the profile records four things: what triggers an impact assessment at the company, the structure template extracted from the seed assessment (the team's reference impact assessment), the typical depth, and who signs off.